**Finance wants a breakdown of what letting Claude run shell commands adds to each API call. What line items belong on it?**

Three belong there when a request uses Claude's bash tool. The first is the tool definition, which adds 325 input tokens on Claude 4.7 and later models and Claude Mythos Preview, or 244 on Claude 4.6 and earlier models. The second is the tool use system prompt, whose size is set per model and which applies whenever any tool is present in the request, bash or otherwise. The third varies with the work: command outputs on stdout and stderr, error messages and large file contents all consume additional tokens when your application returns them to Claude as tool results.